Lucía, a recruiter, wants Claude to work with her own tools when she chats with it privately in Slack. She has clicked through Slack's preferences twice, looking for a place to link them.

Slack has no connector settings of its own. With Claude Tag, a one-to-one DM runs on the user's own claude.ai account, so the personal connectors Lucía adds to that account are the ones that apply in her DM with Claude.

She adds the connector to her own account on claude.ai and checks that it is listed at `claude.ai/customize/connectors/yours`. Then she returns to her one-to-one DM in Slack and makes her request. Channels follow another rule: a channel session uses the connections an admin attached to it.